**Session binding, identity checks and rate limits on MCP servers**

Checking identity once is not enough for an MCP server that sends users to a browser URL: verification is required both when the flow begins and when it ends. The state of each elicitation also has to be tied to an authenticated user session, and appropriate rate limiting has to be in place. These three duties are the server implementation requirements for URL mode elicitation, stated in the Model Context Protocol proposal SEP-1036. It was created 2025-07-22, has reached Final status, and does not include later protocol changes.